The Console Admin API key keeps three restrictions even when an admin has turned on **Allow API keys to perform sensitive actions** in the Claude Console. It can't set a workspace's External Storage or human review. It can't add, change, or delete an OpenTelemetry destination, or change which workspaces a destination covers. It also can't send the `data_controls` requests for Claude Models on Google Cloud (Google managed). The cause is the same in every case: this key type belongs to neither a user nor a service account. An access token is the credential to send for these Admin API requests.